# Upgrade checklist for tooling built on Claude Code 2.1.316 and 2.1.317

Teams that maintain scripts, Agent SDK applications or dashboards around Claude Code can work through this list.

- [ ] **Move fast mode off Opus 4.8.** The notes for 2.1.316 (October 31, 2026) marked it deprecated from October 30, 2026, and scheduled removal for November 30, 2026. Do not count on a fallback: once removed, those requests fail with an error and are not served by standard Opus 4.8. Migrating to Opus 5.5 keeps the speedup.

- [ ] **Decide what a broken hook should do.** Version 2.1.317 (November 3, 2026) added `onFailure: "block"` for Agent SDK hook callbacks. Set it where a callback failure should stop the action instead of letting it through.

- [ ] **Drop handling for the Read stub.** Code that looks for "file unchanged since your last Read" has nothing left to match, because 2.1.317 removed that stub. Reading an unchanged file again gives back its content.

- [ ] **Revisit timing assumptions about SendMessage.** Since 2.1.317, a message sent to a running background agent gets there sooner. The agent's current command is moved to the background and keeps running.

- [ ] **Extend OpenTelemetry (OTel) queries.** Metrics, events and spans gained `anthropic.plan`, `anthropic.seat_type`, `anthropic.provider` and `anthropic.custom_base_url` in 2.1.317.

Verify the deployed release with:

```bash
claude --version
```